A freelance developer named Tomás is finishing a booking site for a yoga studio. Members need a way to log in and stay logged in as they move between pages, and the class schedule editor should be closed to people who haven't logged in. He worries about copying code from an old tutorial.

The Clerk plugin for Claude addresses each of these needs. According to its Claude marketplace listing, the plugin gives access to up-to-date Clerk SDK snippets and implementation patterns for sign-in flows, session management and route protection. An SDK snippet is a short piece of code that uses Clerk's software development kit. Sign-in flows cover the login steps, session management covers keeping a member logged in, and route protection restricts who can reach a page such as the editor. Tomás can add the plugin from claude.com/marketplace/plugins/clerk and work on all three directly through Claude.